**Glossary: five terms for a running Claude Managed Agents session**

Claude Managed Agents is in beta under the header `managed-agents-2026-04-01`. These terms describe what happens once a session, meaning a running agent instance inside an environment, receives work.

**User event.** A message that the application sends to the session, such as an event of type `user.message`. Sending one starts the sequence that the remaining entries describe.

**Sandbox.** The place where the agent's work is carried out. After a user event arrives, the platform provisions one, and the environment configuration determines how it is built. File writes, bash commands and other tool calls execute there. Web search and web fetch are the exceptions, because they run outside the sandbox.

**Agent loop.** The stage that follows provisioning. The agent's model, for example `claude-opus-5-6`, reads the message and determines which tools to use.

**Session event stream.** The channel that carries real-time updates to the application while the agent works. Event types include `agent.message` for the agent's text and `agent.tool_use` for a tool call. This is the feature to use when an application has to handle events or steer an agent that is already running. It answers a different need from scheduled deployments, which run an agent on a recurring cron schedule.

**`session.status_idle`.** The event that an agent emits when it has nothing more to do. Going idle comes last in the handling of a user event: the sandbox has been provisioned, the loop and its tools have run, and the events have been streamed. A program that only waits for one task to finish can stop reading the stream when this event arrives.